**Q: All the raw audio callbacks in the Zoom Video SDK for Linux include a user pointer, correct? I was planning to read it from the mixed audio one.**

That is mistaken: only one of the three does. `IZoomVideoSDKDelegate`, the SDK's event callback interface, delivers raw audio through a mixed, a one-way and a shared callback, and each passes an `AudioRawData*`, the handler for PCM audio data. In the Linux API reference in the partner-built Zoom plugin, `onOneWayAudioRawDataReceived` alone adds an `IZoomVideoSDKUser* pUser`. `onMixedAudioRawDataReceived` and `onSharedAudioRawDataReceived` take the audio pointer and nothing else.

```cpp
virtual void onMixedAudioRawDataReceived(AudioRawData* data_) = 0;
virtual void onOneWayAudioRawDataReceived(AudioRawData* data_,
                                         IZoomVideoSDKUser* pUser) = 0;
virtual void onSharedAudioRawDataReceived(AudioRawData* data_) = 0;
```